Grace stepped away for coffee while Claude Code was running a deployment CLI for her, just as a box offering a plugin appeared. Later she wondered whether something had been installed without her, and how to stop such offers if she ever wanted to.

The box was Claude Code's **Plugin recommendation** dialog, which appears after a CLI emits a `<claude-code-hint />` tag for an official-marketplace plugin. Leaving it unanswered for 30 seconds counts as **No**, so walking away declined the offer.

The dialog has three choices. **Yes, install** installs the plugin at user scope. **No** declines it. **No, and don't show plugin installation hints again** turns off future hint prompts for that user. Claude Code prompts for each plugin only once regardless of the answer, so Grace will not be offered this one again.